**Reference card: equity-research and private-equity commands in Claude for Financial Services**

In Anthropic's Claude for Financial Services repository, a slash command is the explicit trigger for a skill, and its name often differs from the skill's name. This card sorts selected skills from the equity-research and private-equity plugins by whether the two names agree.

**Names that differ**

| Command | Skill (plugin) | Output |
|---|---|---|
| `/earnings` | earnings-analysis (equity-research) | Quarterly update reports after earnings |
| `/initiate` | initiating-coverage (equity-research) | Institutional-quality initiation reports |
| `/sector` | sector-overview (equity-research) | Industry landscape and thematic reports |
| `/thesis` | thesis-tracker (equity-research) | Maintained and updated investment theses |
| `/catalysts` | catalyst-calendar (equity-research) | Tracking of upcoming catalysts across coverage |
| `/screen` | idea-generation (equity-research) | Stock screening and idea sourcing |
| `/returns` | returns-analysis (private-equity) | IRR/MOIC (internal rate of return, multiple on invested capital) sensitivity tables |
| `/portfolio` | portfolio-monitoring (private-equity) | Tracking of portfolio company KPIs and variances |
| `/value-creation` | value-creation-plan (private-equity) | Post-close 100-day plans and EBITDA bridges |

**Names that match**

In equity-research, `/earnings-preview` gives scenario analysis and key metrics before earnings, `/model-update` updates financial models with new data, and `/morning-note` writes morning meeting notes and trade ideas. In private-equity, `/unit-economics` covers annual recurring revenue (ARR) cohorts, lifetime value to customer acquisition cost (LTV/CAC), net retention and revenue quality. Investment committee memos are drafted with `/ic-memo`, and `/ai-readiness` assesses a portfolio company's AI readiness.

The repository warns that nothing in it constitutes investment, legal, tax or accounting advice.